**I saw a Code with Claude session called "Build a production-ready agent with Claude Managed Agents." Is that just a talk with slides, or do people actually build something?**

People build something. The Code with Claude listing describes "Build a production-ready agent with Claude Managed Agents" as a hands-on build session for Claude Managed Agents. According to that description, attendees start from scratch and deploy a production-ready agent. After deployment, they debug and monitor that agent live in the developer console. The session therefore covers two stages of work: getting an agent deployed with Claude Managed Agents, and then watching and troubleshooting it in the console while it runs.